`CLIENT_ASSERTION_FILE` names the file from which this Python function reads the client assertion (your app's JWT) to refresh tokens in Claude Platform Linked billing (beta). `httpx2` comes with the Anthropic SDK.

```python
import os
from pathlib import Path

import httpx2


def refresh_tokens(refresh_token: str) -> dict:
    assertion_file = Path(os.environ["CLIENT_ASSERTION_FILE"])

    response = httpx2.post(
        "https://auth.claude.com/v1/oauth/token",
        json={
            "grant_type": "refresh_token",
            "refresh_token": refresh_token,
            "client_id": "clid_01ABcDeFgHiJkLmNoPqRsTuV",
            "client_assertion_type": "urn:ietf:params:oauth:client-assertion-type:jwt-bearer",
            "client_assertion": assertion_file.read_text().strip(),
        },
        timeout=10,
    )
    if not response.is_success:
        raise RuntimeError(f"Refresh failed: {response.status_code} {response.text}")
    return response.json()
```

This plain call has no failure handling. Some retries after a failed refresh end the customer's connection, and some failures mean that you pause every customer's refreshes.